Intuit TurboTax, a plugin in the Claude marketplace, lists three tools on its page:

```
tax_filing_options
tax_estimate
expert_search
```

These three names make up the Tools list shown for the plugin. The rest of the listing says the plugin provides fast federal tax estimates, helps users discover filing options, and connects users with tax pros when they want expert help.